**When a Claude Code artifact gets counted**

The first save by a Claude Code session is the event that gets counted for an artifact, and it is recorded a single time, on that day. Since no creation falls on two days, totals over a range requested with `starting_date` are exact sums of non-overlapping daily numbers. A day before 2026-08-17 reports 0, because counting began on that date. Claude Enterprise organizations find this number in `claude_code_metrics.core_metrics.artifacts_created_count`, returned by the Claude API's beta List User Activity endpoint (`GET /v1/organizations/analytics/users`) to keys with the `read:analytics` scope.